The scope check in `nda-review`, a skill in the commercial-legal plugin of Anthropic's claude-for-legal repository, looks at whether a document does more than its name suggests. According to the skill, mutual commercial NDAs can hide standstills, licensing grants, exclusivity, non-solicits, non-competes, IP assignments, rights of first refusal, most-favored-nation clauses, and arbitration or jurisdiction clauses that govern far more than confidentiality disputes.